**Three things that do not interrupt the record**

Never running a verifier, leaving the program, and rejoining later all leave your organization's signed event record intact. After you leave, the endpoints you used before still let you read and verify it. After you rejoin, the existing log carries on, and consistency proofs bridge the inactive period. Checking is your choice, and an auditor holding an API key with the Activity Feed scope can verify events you supply. This record is the Access Transparency transparency log, currently in beta.